**Our network team handed me about forty ranges for Claude's IP allowlist. Is there a quick way to enter them, and will I hit a ceiling?**

You can enter several together. Click **Add entry** in the Claude Console or **Add IP range** in claude.ai, separate the addresses or ranges with commas, and press Enter:

```
203.0.113.5, 203.0.113.0/24, 2001:db8::/32
```

Forty is far below the ceiling, since the list holds up to 1,000 entries in total. An entry can be a single address or a CIDR range, so one range can cover a whole block of addresses. Click **Save** and confirm when you're done, because nothing changes before that. IP allowlisting is a beta feature.